A data analyst, Noor, has a plugin that cleans several spreadsheets and then writes a report. In her own sessions the job finishes. In her automated tests, some runs stop after about five minutes and others stop before reaching the report step.

She is meeting the per-run defaults of `claude plugin eval`, the Claude Code command (v2.1.269 or later) that runs a plugin against test cases and scores the results. A run defaults to 10 turns and 300 seconds.

Both limits are set in the case, which is the test's `prompt.md` or `case.yaml` in its own directory under `evals/`. Noor raises `max_turns` for runs that hit the turn cap and `timeout_seconds` for runs that time out. To keep spending under control with the higher limits, she uses `--max-cost-usd` as the cost ceiling rather than tight per-run limits.